A print shop's developer treats `terraform destroy` as an undo button: tear down the catalog agent's setup tonight, recreate it tomorrow. The plan on screen lists an `anthropic_skill` and an `anthropic_workspace`.

With the Anthropic Terraform provider (beta), what a destroy does depends on the resource type, and these two lose things. Destroying the skill deletes every version of it, not just the newest. Destroying the workspace archives it for good and ends its API keys, so any shop service using one of those keys is cut off.

For other types, the deletion protection page in the provider's docs and the Terraform Registry describe the effect. `deletion_protection` is on by default and makes a destroy of a protected resource fail, but not every type has it, so the developer should check each line of the plan before agreeing to it.